**Approving Claude Code tool use from a channel**

Tool approval prompts in Claude Code can be forwarded to a channel and answered remotely, a mechanism called permission relay. A channel is a research preview MCP server that pushes events into a session, and one with a trusted sender path can opt in. It does so by giving an empty object to the optional constructor key `capabilities.experimental['claude/channel/permission']`:

```ts
experimental: { 'claude/channel': {}, 'claude/channel/permission': {} },
```

A channel that doesn't want relay leaves the key out or uses `false`, with one caveat: Claude Code versions earlier than v2.1.234 counted `false` as a declaration.